A developer working in Claude Code needs a new USB hub and would like the assistant to pay for it without his leaving the terminal. He has heard that Claude can buy things through Stripe's wallet, but he finds no such option there.

The wallet is called Link, and it is available only in Claude Duet. For now it isn't available in Claude, Cowork, or Claude Code. Claude Duet is a research preview for Pro and Max plans in the US, and paying with Link also requires a US payment method.

If he is in the US on a Pro or Max plan and has a US payment method, he can make the request in Claude Duet. There he selects his avatar, selects the option to connect payments, chooses Link, signs in and approves access. Claude Duet then pays for the hub only after he approves the amount.